**Separate stream for grader events in Managed Agents?**

There isn't one to open. Outcomes in Claude Managed Agents (beta) report grading on the standard session event stream, which you read with `sessions.events.stream` or `sessions.events.list`. An outcome is a task with a rubric that a separate grader scores after each iteration, and it adds three event types:

- `span.outcome_evaluation_start`: the grader began scoring an iteration.
- `span.outcome_evaluation_ongoing`: a heartbeat while the grader runs.
- `span.outcome_evaluation_end`: the grader finished an iteration.

These arrive alongside the usual `agent.*` and `session.*` events, so the code that already consumes your session's events can handle them by branching on the event `type`.